Which region belongs in the runbook? A developer at a language school is writing down how colleagues should create, and later update, the Amazon S3 bucket that the school holds for Enterprise Frontier Safeguards (EFS) on Claude Platform.

The EFS customer bucket Terraform file takes the region in two places, the `AWS_REGION` environment variable and the `region` variable. The values must match, or the apply stops with nothing changed. The runbook needs three cases:

- Reapplying: the region of the earlier apply.
- First apply: the region in the Claude Console's command.
- No Console command: `us-east-1`, which Anthropic recommends.

In bash or zsh:

```bash
terraform init
AWS_REGION=us-east-1 terraform apply -var "bucket_name=<bucket name>" \
  -var "organization_id=<organization id>" -var "region=us-east-1"
```

If another company supplied the organization id, each apply also needs `-var "user_profile_id=..."`, unless the school's copy has that value written in.